**Q: I handle the budget for a small design studio, and we're winding down our Claude Team plan. A colleague told me that we'll still get billed for one more cycle after we cancel. Is that right? I need to know what to put in the forecast.**

Your colleague is mistaken. When a Claude Team plan subscription is canceled, the organization isn't charged for the next billing cycle, so your forecast doesn't need a further Team plan charge for that cycle. The studio's team also keeps access to Claude until the current billing cycle ends. To cancel, an Owner or Primary Owner of your organization goes to Organization settings > Billing.